Rendering a video preview takes several minutes in a marketing studio's editing assistant. The agent calls a render tool that the studio's own backend carries out, and the developer wants users to be able to ask for caption changes in the meantime. Her first idea was to return a fake "job started" result and deliver the real one later in a chat message.

Claude Managed Agents (beta) covers this case with async tools, which let the agent keep working and answer messages while slow tool calls run. The setting is `async_tools`, and it is passed when the session is created.

The client's side changes too. A session streams events back to the application, and the application sends tool results in. With async tools, the client answers each call as that call's event arrives.